A company that needs custom rate limits, dedicated support, custom terms or a lower price at volume on the Claude API is looking for Anthropic's enterprise pricing, reachable at sales@anthropic.com or through the Claude Console. Being on a standard usage tier means paying the published per-model rates. Discounts for heavy usage aren't guaranteed, since each is negotiated individually, and discounts for academic and research use are likewise a possibility and not a promise.